A logistics company wants one shipment-tracking service that many employees' AI clients can reach at the same time. Mei Lin, the engineer on the project, has sketched separate URLs for sending calls, receiving results and streaming updates, and wonders whether the Model Context Protocol (MCP) needs that many.

It needs one. With the Streamable HTTP transport in MCP revision 2026-07-28, the server operates as an independent process that can handle multiple client connections, which suits a shared service. The server MUST provide a single HTTP endpoint path that supports POST. That path is called the MCP endpoint, and it could look like this:

```
https://example.com/mcp
```

Mei collapses her three routes into this one. Clients POST each JSON-RPC message to it, and the server replies to a request with a JSON object or a Server-Sent Events stream.